Webhook delivery is one of three ways to follow state changes in Claude Managed Agents, alongside a server-sent events (SSE) stream and polling. With a webhook, Anthropic makes a POST request to an HTTPS endpoint that you operate when a Managed Agents resource changes state. Every such request is HMAC-signed. Its body is thin, limited to the event type and resource IDs, so the receiving server fetches the resource afterward to get the current state.